Where is the call that removes a cap? A developer automating Claude workspaces for a hotel chain's concierge bot has found how to lower a limit and is hunting for a separate way to undo one.

In the Rate Limits API, one endpoint does both jobs: `POST /v1/organizations/workspaces/{workspace_id}/rate_limits/{rate_limit_id}`, called with Admin API credentials. Each request targets a single rate limit group, identified by `rate_limit_id`, so changing two groups takes two requests. The body is a `limits` array of `{type, value}` entries, where `type` is a limiter type such as `requests_per_minute`:

```json
{
  "limits": [
    { "type": "requests_per_minute", "value": 2000 },
    { "type": "input_tokens_per_minute", "value": null }
  ]
}
```

The first entry sets a workspace override and the second clears one. The array needs at least one entry, and every entry must name a different limiter type. Changes take effect within about an hour, and setting workspace limits is not available on Claude Platform on AWS.